Words are welcome right after a pause, but a new toolset is not. When the latest `assistant` turn in a Claude Messages API conversation stops on a server tool result, an application can immediately add a system message with `text` blocks. Granting or withdrawing a tool takes two steps: let the turn resume, then send the change in the following system message. The blocks that must wait are `tool_addition` and `tool_removal`, part of the mid-conversation tool changes beta on select models.